Several deals on a private equity associate's list have no closing date yet, and two never disclosed valuations. He considers dropping those columns from his slide to avoid empty cells.

The Top Deals table in the S&P Global plugin's funding-digest skill is compact and shows the 4–6 most notable deals. Its nine columns are Company, Type (Series X), Announced, Closed, Amount ($M), Pre-Money ($M), Post-Money ($M), Lead Investor and Deal Link.

Announced and Closed are required and must always be present. They show dates in `MMM DD` format, such as "Jan 15". When a date is not available, the cell shows "—". The same dash fills a cell when the pre-money or post-money valuation is not disclosed. The associate's table therefore keeps its columns and marks the gaps with dashes.